# Test plan: requests that a Claude API wrapper should never send

A wrapper that builds raw Claude Messages API requests can catch invalid combinations before they reach the network. The cases below cover the `thinking` object, which configures extended thinking, and the beta `fallbacks` parameter, which lets another model take over a request that Claude Fable 5.2 declined.

| Case | API behavior | Wrapper should |
|---|---|---|
| `budget_tokens` to Fable or Mythos 5/5.1/5.2, Opus 4.7+ or Sonnet 5+ | Removed; 400 | Block, suggest `{"type": "adaptive"}` |
| `budget_tokens` to Opus 4.6 or Sonnet 4.6 | Deprecated | Warn, suggest adaptive thinking |
| `{"type": "disabled"}` to Opus 5.6, Sonnet 5.6 or Opus 5.5, any effort | 400 | Block |
| `{"type": "disabled"}` to Opus 5 at `xhigh` or `max` | 400 | Block |
| `fallbacks: "default"` with `server-side-fallback-2026-06-01` | Scalar form needs `-2026-07-01` | Block |
| A `server-side-fallback-*` value other than `-2026-06-01` or `-2026-07-01` | 400 | Block |
| `fallbacks` in a Batches API request | Rejected | Block |
| `fallbacks` on Amazon Bedrock, Vertex AI or Microsoft Foundry | Unavailable | Block |
| `fallbacks` on Claude Platform on AWS | Not listed in the documentation | Warn |

Positive cases guard against overblocking. Claude Opus 5 with thinking disabled at effort `high` or lower must pass. An array such as `[{"model": "claude-opus-4-8"}]` must pass under either of the two valid beta headers.

Models that predate Opus 4.6 and Sonnet 4.6 need boundary tests of their own, since they use `"type": "enabled"` with `"budget_tokens": N`. With `max_tokens` at 16000, the wrapper should allow budgets of 1024 and 15999. It should stop 1023, which is under the minimum, and 16000, which is not below `max_tokens`.